**Managed Agents vault changes in Anthropic Java SDK 2.61.0**

Version 2.61.0 of the Anthropic Java SDK, released 2026-09-04, made two changes involving vault credentials. It raised the limit on a Managed Agents vault refresh token to 8192 characters. It also used write-only arguments to keep vault credential secrets out of Terraform state.